Omar launches short-lived virtual machines that each run one `claude -p` job with `CLAUDE_CODE_SYNC_SKILLS=1`, which downloads the skills enabled for his claude.ai account and requires claude.ai authentication. Each run pauses briefly before starting, and on a slow network a skill is occasionally missing from the first query.

The pause is expected. On a machine that hasn't synced skills before, a Claude Code `-p` run with this variable also waits for the skill list, for up to `CLAUDE_CODE_SYNC_SKILLS_WAIT_TIMEOUT_MS` milliseconds. The default is 5000, and once it is exceeded the first query runs with whichever skills have arrived. Every one of Omar's machines is new, so each one waits, and he gives them more time:

```bash
export CLAUDE_CODE_SYNC_SKILLS=1
export CLAUDE_CODE_SYNC_SKILLS_WAIT_TIMEOUT_MS=15000
claude -p "Audit the dependency list"
```